Models API responses gained three fields on March 18, 2026: `max_input_tokens`, `max_tokens` and `capabilities`, the last of which is an object. Anthropic added them to both of these Claude API calls:

```
GET /v1/models
GET /v1/models/{model_id}
```

With these fields, code can query the API to discover what each model supports.